**Minimum Claude Code version for Claude for Government**

Version 2.1.336 is the oldest Claude Code release that meets the requirement for connecting to Claude for Government with managed settings; later versions qualify too, and earlier ones do not. Claude Code is an early access product in Claude for Government. To see whether an agency device is current enough, open a terminal on it and run this command:

```bash
claude --version
```